When investigating a leaked Compliance Access Key or Admin API key, an audit with zero matches is inconclusive. The key may still have been used, because certain requests to the Claude Compliance API produce no activity record, successful requests among them. This limits what can be concluded from the `compliance_api_accessed` activity type in the Activity Feed: its absence for a key is no proof that the key sat idle.